A museum is commissioning an audio-guide app whose tour scripts will be drafted by Claude through Amazon Bedrock's `bedrock-runtime` endpoint, which serves the `InvokeModel` and `Converse` APIs. The developer has run `aws sts get-caller-identity` and seen her credentials accepted, so she assumes that the first request can go out.

One step remains. Valid credentials identify the AWS account, while access to Anthropic models is requested separately. She opens the AWS Console, goes to Bedrock and then Model Access, and requests access to Anthropic models there.

The region deserves a check at the same moment, because Anthropic model availability on Bedrock varies by AWS region. Before settling on where the audio-guide backend will run, she looks up her chosen Claude model in the AWS documentation on model availability by region, which carries the latest information.